Two edits to the settings file turn on signed agent tokens for a self-hosted Claude Managed Agents server. One adds the hostname of the receiving MCP server or gateway to `mcp.allowed_hostnames`. The other states where the public keys are published, where the signing key lives, and which MCP URL prefixes can get a token for each receiver:

```yaml
agent_identity:
  issuer: https://agents.example.com
  key_file: /run/cma-server/agent-identity/signing-key.pem
  direct:
    audiences:
      - audience: https://mcp-gateway.example.com
        urls:
          - https://mcp-gateway.example.com
```

In this `agent_identity` section, `urls` holds those prefixes, and `audience` identifies a single receiver by an `https://` URL.